Only one of three values files changed, so the developer of a catering firm's event-menu agent plans to hand Helm just that file. The other two, plus a `--set` override typed during the original install, seem safe to omit.

They aren't. When a settings change is applied to self-hosted Claude Managed Agents on Kubernetes, Helm can drop any values file or `--set` value that's left off the command. The base command is:

```bash
helm upgrade cma-server kubernetes/server/chart --namespace cma-server --wait
```

It must be accompanied by every values file and every `--set` value that the servers currently use, changed or not. For the catering firm, that means all three files and the old override, so the developer first collects what the running servers were deployed with. The command is run from the top directory of the installed release's archive, not from a newer one.